**Explicit instructions for tool use**

Explicit instructions tell Claude directly to act. Claude's latest models (Claude 4.6 and later models and Claude Haiku 4.5) are trained for precise instruction following and benefit from clear direction to use specific tools. The first prompt below may yield suggestions alone, while the other two get the changes made.

```text
Can you suggest some changes to improve this function?
```

```text
Change this function to improve its performance.
```

```text
Make these edits to the authentication flow.
```